**Once EFS has its own org, where are a BAA customer's PHI workloads supposed to run?**

One question decides it: does your Business Associate Agreement (BAA) coverage rely on Legacy Zero Data Retention (ZDR)?

- **It does:** run workloads with protected health information (PHI) in your Legacy ZDR workspace, in an organization without the no-PHI record (Anthropic's record of your confirmation that an organization processes no PHI).
- **It doesn't, or you have no Legacy ZDR:** run them in a separate organization with HIPAA readiness turned on.

In every case, PHI stays out of the organization running Enterprise Frontier Safeguards (EFS), which is in beta on Claude Platform and isn't HIPAA-eligible. To check what your BAA covers, use the HIPAA Implementation Guide at trust.anthropic.com/resources.